**Q: What shapes can `BetaComplianceSettingsState` take in the Claude API beta?**

There are two. In the Claude API's beta Compliance Settings, `BetaComplianceSettingsState` is a union type, meaning that a value is one or the other of two objects, and the `type` field tells them apart.

The first is `BetaComplianceSettingsStateEnabled`, whose `type` is `"enabled"`, with a default of `enabled`:

```json
{ "type": "enabled" }
```

The second is `BetaComplianceSettingsStateDisabled`, whose `type` is `"disabled"`, with a default of `disabled`:

```json
{ "type": "disabled" }
```

Each default applies to the `type` field of its own object: `enabled` for the enabled variant and `disabled` for the disabled variant.